Edits to listener scripts can be picked up while the email-agent demo (Anthropic's claude-agent-sdk-demos repository, TypeScript) is running. A change to any `.ts` file in the listeners directory triggers a full reload through `loadAllListeners()`, not just a reload of that file, and a callback then receives the updated `ListenerConfig` array. The directory is observed with `watch` imported from `fs/promises`. The feature is started by calling `ListenersManager.watchListeners`, whose signature is:

```typescript
async watchListeners(onChange: (listeners: ListenerConfig[]) => void)
```